**List Plugins (Claude API)**

List Plugins is a beta Organization endpoint of the Claude API that returns the Plugins created under the organization, ordered newest first. Its results span two kinds of plugin marketplace, the places where Plugins live: the organization's own marketplaces and the personal marketplaces that belong to individual members.

```
GET /v1/organizations/plugins
```